**Structured log messages from server to client in MCP**

A severity level, a logger name that may be omitted, and a payload of any JSON-serializable data: these three parts make up a log notification sent by a Model Context Protocol (MCP) server to its client. How much of this output arrives is set by the client on a per-request basis, using `_meta` on the request. The standardized feature that defines this exchange is called Logging. Protocol version `2026-07-28` deprecates it and advises against adopting it in new implementations.